`unexpected tool_use_id` is the error that a bike-share operator's fleet assistant gets when it sends a saved conversation again after a crash. The logs show that a quick dock lookup raised an exception at the moment a slow rebalancing plan had finished.

With async tools on the Claude Messages API, a slow call is answered at once with a running result, and its final output is sent afterward as a late result. When a tool error ends the loop, the program loses Claude's response and the late results that were about to go out. The calls behind those results stay `running`, and sending that conversation again can return the `unexpected tool_use_id` error.

The fix belongs in the loop. When a quick tool fails or a slow tool can't start, the loop answers that call with a `tool_result` whose `status` is `failed` and carries on.